`PostToolUse`, `Stop`, `PermissionRequest`, and `PreToolUse` hooks in Claude Code do not share one JSON decision format. `PostToolUse` (after a tool call succeeds) and `Stop` (when Claude finishes responding) use a top-level `decision: "block"` field. `PermissionRequest` uses `hookSpecificOutput.decision.behavior`. `PreToolUse` uses `hookSpecificOutput.permissionDecision`. Hooks with `type: "prompt"`, which perform a single-turn LLM evaluation, handle output differently from these patterns.